**Worked example: filling out a contact list with RocketReach in Claude**

Suppose a sales representative has a partial list. Some rows hold only a LinkedIn URL, others a name and employer, and a few just an email address. She has added RocketReach from the Claude marketplace, a connector that finds verified work emails, phone numbers and company data without her having to leave the conversation.

*First request: enrichment.* Enrichment means adding data to a list that already exists. She pastes her rows and asks Claude to enrich them through RocketReach. Each of her three row types is a supported starting point, since the connector accepts LinkedIn URLs, names and employers, and email addresses. It also accepts NPI numbers, a fourth input that her list does not happen to use.

*Second request: checking addresses.* She is unsure whether the email-only rows are still usable. She asks Claude to test them, because RocketReach can report whether an address is verified and able to receive mail.

*Third request: background on employers.* Several contacts work at firms she does not know, so she asks for company profiles. A RocketReach profile covers seven items:

- description
- industry
- employee count
- revenue
- founded year
- tech stack
- social links

All three requests take place in the same conversation with Claude, covering contact details for people, the status of email addresses and information about the companies.